# Questions and answers: regulations and the privacy-legal practice profile

The privacy-legal plugin in Anthropic's claude-for-legal repository keeps a practice profile, written by its cold-start-interview skill. One part of the profile, the regulatory footprint, lists only the regulations that apply to the company.

**Does GDPR go into the footprint by default?**
No. The interview skill tells Claude not to assume it applies and to ask whether the company actually has EU data subjects. The skill observes that many US-only B2B companies hear they "should probably care about GDPR".

**Is the footprint fixed after setup?**
It is one of the three sections that the skill says people adjust most, and it shifts as the company enters new markets. The other two are the playbook for data processing agreements (DPAs), which changes as the team negotiates more and hardens positions, and the response timing and systems list for data subject access requests (DSARs), which follow changes in the data landscape.

**How is it updated?**
The profile is plain text at `~/.claude/plugins/config/claude-for-legal/privacy-legal/CLAUDE.md`, so a direct edit works. The interview can also be re-run for one part or in full:

```
/privacy-legal:cold-start-interview --redo <section>
/privacy-legal:cold-start-interview --redo
```

A separate flag, `--check-integrations`, re-checks what is connected. Plain requests such as "change my escalation threshold to Y" or "update my playbook to prefer X" cause the relevant skill to write the change.

**What handles a new regulation?**
`/privacy-legal:reg-gap-analysis` diffs it against the team's policy. Its output has two parts: a list of gaps, and a remediation plan that assigns owners and deadlines. Like all of the plugin's output, the result is a draft for attorney review.